**"Move High-Risk Tests Earlier"**

"Move High-Risk Tests Earlier" is the first of five mitigation strategies in the risk assessment skill of Anthropic's Bio-Research plugin. It asks: "Can a quicker, cruder test be designed that answers most of what's needed?" Its example concerns a researcher who would otherwise wait 2 years to validate that a new cell type exists. The skill suggests considering three alternatives: using existing markers as a proxy, testing in a simpler model system first, or using computational predictions to increase confidence.